**Glossary: the types a Go program meets when streaming from the Claude API**

These entries cover the Claude API Go SDK. The first four belong to plain streaming with `client.Messages.NewStreaming`, and the last two belong to streaming with tools, which is in beta.

**`anthropic.MessageNewParams`** is the request. Its `Messages` field is a `[]anthropic.MessageParam`, and a user turn is a text block wrapped in a user message:

```go
params := anthropic.MessageNewParams{
    Model:     "claude-opus-5-6",
    MaxTokens: 64000,
    Messages: []anthropic.MessageParam{
        anthropic.NewUserMessage(anthropic.NewTextBlock("Write a haiku")),
    },
}
```

**The event** is the value that `stream.Current()` returns inside a `for stream.Next()` loop. Its concrete type comes from `switch eventVariant := event.AsAny().(type)`.

**`anthropic.ContentBlockDeltaEvent`** is the event type that a text-printing program matches in that switch. It holds a `Delta`, whose own type is resolved by a second switch, `switch deltaVariant := eventVariant.Delta.AsAny().(type)`.

**`anthropic.TextDelta`** is the delta type that carries reply text. The program writes it out with `fmt.Print(deltaVariant.Text)`. When the two switches have only these cases, every other event type and delta type is passed over.

**`[]anthropic.BetaTool`** (beta) is the list of tools for the streaming tool runner, the helper that builds each message and executes its tool calls. The slice is the first argument of `client.Beta.Messages.NewToolRunnerStreaming` and travels separately from the request params.

**`anthropic.BetaToolRunnerParams`** (beta) is the runner's configuration and the second argument of that call. The request params, which are a `BetaMessageNewParams`, go in the field of the same name, and `MaxIterations` sits next to it:

```go
runner := client.Beta.Messages.NewToolRunnerStreaming(tools,
    anthropic.BetaToolRunnerParams{BetaMessageNewParams: betaParams, MaxIterations: 5})
```